**Four mistaken beliefs about steering a Claude Managed Agents session**

Claude Managed Agents (beta, header `managed-agents-2026-04-01`) lets a client direct a session by sending events. The beliefs below lead to wrong designs.

*"System-level context cannot be added once a session is under way."* It can. An event with `type: "system.message"` goes in the `events` array of a SendEvents request, the same envelope that a `user.message` uses. It appends system-level context.

*"Appended context lasts for one turn."* A `system.message` applies to the current turn and to the turns that follow it.

*"Every model with a 5 in its name accepts it."* Claude Sonnet 5 does not support `system.message`. The supported models are Claude Sonnet 5.5 and later, Claude Opus 4.8 and later, Claude Haiku 5.5, Claude Fable 5, 5.1 and 5.2, and Claude Mythos 5, 5.1 and 5.2. Support is checked against one model only, the agent's primary model. An agent whose primary model is Claude Sonnet 5 therefore cannot use the event.

*"An outcome has no iteration limit unless I set one."* A `user.define_outcome` event, which gives the session a task description and a rubric, always has a limit. Leaving out `max_iterations` sets it to 3, and the largest allowed value is 20. This event raises the limit to 10:

```json
{
  "type": "user.define_outcome",
  "description": "Build a DCF model for Costco in .xlsx",
  "rubric": { "type": "file", "file_id": "file_01..." },
  "max_iterations": 10
}
```